The endpoint pattern for Claude Platform on AWS, where Anthropic operates the Claude API through AWS infrastructure, places the AWS region inside the hostname:

```
https://aws-external-anthropic.{region}.api.aws/v1/...
```

`{region}` stands for the AWS region, a required setting with no default that can come from `AWS_REGION`. Requests to this endpoint are signed with SigV4, the AWS request-signing scheme, and the service name in that signature is `aws-external-anthropic`, the same string that opens the hostname.